**Choosing a model string for programmatic tool calling**

Two separate questions hide inside "does this model work?" when an application depends on programmatic tool calling, the Claude Platform feature where Claude's own code calls your tools from a code execution container. The first is whether the model accepts the required tool version, `code_execution_20260120` or later. The second is whether the model supports the feature. A yes to the first does not settle the second.

Claude Haiku 4.5 is the case that separates them. It takes `code_execution_20260120` and newer versions in a request, but programmatic tool calling is not available on it. The newer `claude-haiku-5-5` does have the feature, so the family name alone is a poor guide.

The supported identifiers, grouped by family, are these:

- Fable: `claude-fable-5-2`, `claude-fable-5-1`, `claude-fable-5`
- Mythos: `claude-mythos-5-2`, `claude-mythos-5-1`, `claude-mythos-5`, `claude-mythos-preview`
- Opus: `claude-opus-5-6`, `claude-opus-5-5`, `claude-opus-5`, `claude-opus-4-8`, `claude-opus-4-7`, `claude-opus-4-6`, `claude-opus-4-5-20251101`
- Sonnet: `claude-sonnet-5-6`, `claude-sonnet-5-5`, `claude-sonnet-5`, `claude-sonnet-4-6`
- Haiku: `claude-haiku-5-5`

An application that picks its model from configuration can ask the platform instead of relying on a copied list. The Models API reports a value named `capabilities.code_execution.supported` for a model. Reading it tells you whether that model supports programmatic tool calling, and the check can happen before any request is sent. For a service whose model string may be edited later, this lookup answers the second question directly, which acceptance of the tool version cannot do.